`#wg-ig-group-creation` is the channel on the MCP Contributor Discord where new groups for the Model Context Protocol (MCP) project are proposed. It covers both kinds of group: working groups (wg) and interest groups (ig). Each working group has its own channel named `#<name>-wg`, and each interest group has one named `#<name>-ig`. Responses on the server are best-effort.